**The `retry-after` header in the Claude API**

The `retry-after` header indicates how long to wait after the Claude API has returned a 429 rate limit error. It accompanies the error whichever limit was exceeded: requests per minute (RPM), input tokens per minute (ITPM) or output tokens per minute (OTPM). The 429 error itself describes the limit that was crossed, while `retry-after` supplies the waiting time.